**Swapped only the `model` string in a working browser-automation request and now it errors out. Is the toolset model-specific?**

Yes. If the `model` doesn't support `browser_toolset_20260801`, the Claude API returns `invalid_request_error` before Claude runs. The browser use tool supports these models: `claude-fable-5-2`, `claude-mythos-5-2`, `claude-fable-5-1`, `claude-mythos-5-1`, `claude-fable-5`, `claude-mythos-5`, `claude-opus-5-6`, `claude-opus-5-5`, `claude-opus-5`, `claude-sonnet-5-6`, `claude-sonnet-5-5`, `claude-sonnet-5`, `claude-haiku-5-5` and `claude-opus-4-8`.

Since the rest of your request was already accepted, compare the new model against that list first and switch to one that is on it. This is a request error, so your browser executor receives no tool call and has no `is_error: true` result to send back.